Fabricated or misquoted citations in filings or formal advice have led to sanctions, and pinpoint cites to volume, page or subsection are the likeliest to be fabricated, warns Anthropic's wage-hour-qa skill in the claude-for-legal employment-legal plugin. It asks readers to verify cites against the firm's research tool, the relevant state agency's site, Westlaw or CourtListener. Claude first tests whether Westlaw, CourtListener or a firm-configured research MCP is reachable. When none returns results or none is configured, the reviewer note's Sources line says so, no separate banner appears, and inline `[model knowledge — verify]` tags remain.